**Q: I thought only unpinned company plugins get held for scanning. Can a pinned plugin or someone's personal plugin in Claude Enterprise be held too?**

Both can. A version is said to wait when it has been stored but the served version stays unchanged pending the new version's content scan. With scanning on, an unpinned organization-owned plugin can have a waiting version that was saved in claude.ai or stored by a Git synchronization. On a pinned plugin (`served_version_pinned: true`), a version saved in claude.ai can wait as well. On a member-owned plugin (`owner.type` of `user`), a version saved in claude.ai or stored by a Git synchronization can wait in the same way. During the wait, `latest_version_id` and `served_version_id` differ.